Step 2 of the termination-review skill in Anthropic's employment-legal plugin is the high-risk flag scan, which the skill calls the most important step. Claude is told to check every flag listed in the plugin's CLAUDE.md configuration. The default set has eight flags: recent complaint, protected leave, protected class plus timing, whistleblower, thin documentation, comparator problem, contract/handbook promise, and exempt misclassification.